Tomasz, a regulatory affairs specialist, is asked in a meeting why his group is slower than the marketing department to adopt AI tools. He needs a plain explanation of what makes mistakes costlier in his field.

Anthropic's Life sciences AI adoption index page makes this argument directly: "In life sciences, AI errors have real consequences." It gives three examples, namely a misplaced finding in a regulatory submission, a flawed protocol, and a citation that doesn't hold up under review. The page adds a second difficulty that Tomasz can raise, which concerns the data itself. According to Anthropic, life sciences data is fragmented across discovery, development and manufacturing.